**Q: My understanding is that closing a matter in the ai-governance-legal plugin archives the files and doesn't erase them. Can you confirm?**

That is correct. The `close <slug>` subcommand of the matter-workspace skill, in Anthropic's claude-for-legal repository, never deletes. It logs the close date in the matter's `history.md` and moves the folder `matters/<slug>/` to `matters/_archived/<slug>/`, both under `~/.claude/plugins/config/claude-for-legal/ai-governance-legal/`. For example:

```
/ai-governance-legal:matter-workspace close zenith-renewal
```

This puts the files in `matters/_archived/zenith-renewal/`. The skill's stated reason for archiving is that closed matters remain readable for retention and conflicts purposes.